**Starting a fresh sandbox for each session with your own script**

To launch a separate sandbox for every Claude Managed Agents (beta) session on any platform, split the job in two. A poller on the host claims work items, and a script of yours starts one sandbox for the session behind each item. The script is invoked once per work item. The `ant` CLI supplies the poller, and you hand it the script's path through `--on-work`, so a script saved as `spawn.sh` is put to work by running `ant beta:worker poll --on-work ./spawn.sh`.